**Should my sandbox worker reconnect to the MCP server for each tool call?**

*I've declared the wrapped tools on my Claude agent. My plan was to open a fresh connection per call, probably from Ruby.*

Two parts of that plan need changing. First, connect once: at startup the worker connects to the same MCP (Model Context Protocol) server whose tools you declared, and it holds a single MCP session open for as long as it runs. Allowed calls are forwarded over that session.

Second, serving wrapped tools from a Claude Managed Agents (beta) self-hosted sandbox with the prebuilt worker uses `EnvironmentWorker`. Only the Python, TypeScript, and Go SDKs include it, so Ruby doesn't have it. The `ant` CLI worker can't stand in, since it can't register custom tool implementations.